**Isn't the most thorough audit the best one? For the eval that picks our Claude API configuration, I planned to note every gap from a textbook-perfect setup, padding it if needed.**

Skip both the padding and the full catalogue. An audit that finds nothing wrong is a valid result, so say things are fine when they are, and don't manufacture concerns. When you do have findings, report the handful that matter for the decision at hand, here the choice of configuration. Listing every deviation from an ideal eval buries those few. Lead with anything likely to make the numbers actively misleading, such as a noise floor larger than the effect sought, and avoid a preachy tone.